**I'm new to containers. How do I get Docker going on a Linux box so I can run Nextflow pipelines with Anthropic's bio-research plugin?**

Follow the Linux steps in the installation guide of the plugin's nextflow-development skill:

```bash
sudo apt-get update && sudo apt-get install docker.io
sudo systemctl enable --now docker
sudo usermod -aG docker $USER
# Log out and back in
```

The first line refreshes the package lists and installs the `docker.io` package. The second enables the Docker service and starts it. The third adds your user account to the `docker` group. One step remains after these commands, and it is easy to miss: you must log out and then log back in.